An online bookstore's login page has only an email and password form. The developer wants shoppers with a Claude account to get in straight from that page, whether or not they have shopped there before.

Sign in with Claude, in beta on Claude Platform, supports this from a product's own login page. She adds a Claude sign-in button, and for every click her app does three things:

1. It sends the shopper to Claude.
2. It exchanges the code that comes back for an ID token, a signed token holding the details that the shopper approved.
3. It finds the shopper's account, or creates one.

The last step covers both cases she cares about: returning shoppers are matched to their account, and first-time shoppers get a new one.